**`keyrings create` and `keys describe` in a CMEK setup**

`gcloud kms keyrings create` and `gcloud kms keys describe` open and close the gcloud CLI steps that prepare a Cloud KMS key for Claude's customer-managed encryption keys (CMEK). The first makes a key ring and is skipped when one can be reused. The second, given `--format="value(name)"`, prints the full resource name of the key.

```bash
gcloud kms keyrings create <your-keyring-name> \
  --project=<your-project-id> \
  --location=<region>

gcloud kms keys describe <your-key-name> \
  --project=<your-project-id> \
  --location=<region> \
  --keyring=<your-keyring-name> \
  --format="value(name)"
```